**Decision guide: when may an MCP list result differ?**

The Model Context Protocol's list endpoints are `tools/list`, `resources/list` and `prompts/list`. Earlier spec wording said their results "MAY change over the lifetime of the connection." SEP-2567 (created 2026-03-11), which removes sessions, re-scopes that sentence: results MAY change over time but MUST NOT vary per-connection or as a side effect of other requests on the connection.

| Reason the list would differ | Under SEP-2567 |
| - | - |
| The server deployed a new version | Allowed |
| A user's plan or granted scopes changed | Allowed |
| The request presents authorization for a different principal or scope | Allowed |
| The request arrived on a different connection | Not allowed |
| An earlier request on the connection changed it as a side effect | Not allowed |

The third row is allowed because credentials travel on each request. A server that shows different tool sets to different principals is reading per-request input, not connection state.

**Deciding how long to cache a list.** SEP-2567 does not answer this. Its part is to remove the session as a source of variation, which leaves a stable thing to cache. The complementary SEP-2549 covers duration and invalidation by defining a server-advertised TTL (time to live) on list responses and the interaction with `notifications/*/list_changed`.

**Deciding whether to keep a pagination cursor.** The spec used to advise clients not to "persist cursors across sessions." That advice disappears along with sessions. Its removal promises nothing new, because cursor stability and snapshot consistency are outside the scope of SEP-2567.